Kenji maintains an open-source parser and wants a dedicated reviewer inside Claude Code: one with its own instructions, its own set of tools, and notes that survive from one review to the next.

That helper is a subagent, which runs in its own context window when Kenji or Claude invokes it. He defines it in a Markdown file under `agents/*.md`, for example `.claude/agents/reviewer.md`, which holds the subagent's prompt and tools. Persistent memory for subagents lives in `agent-memory/<name>/`.

Both locations exist at project and global scope. The project copies under `.claude/` can be committed for other contributors. A definition in `~/.claude/agents/` is available across all Kenji's projects on the machine. A subagent with `memory: user` in its frontmatter stores knowledge in `~/.claude/agent-memory/` while auto memory is on.